# Briefing: Four Claude Compliance API Responses That Need Careful Reading

Some responses from the Claude Compliance API behave in ways that a client has to interpret correctly. Four cases follow, one from remote sessions and three from Code Artifacts.

**An empty text block can be deliberate.** Transcripts of remote sessions, the Cowork sessions running in Anthropic-managed cloud environments, come from `GET /v1/compliance/apps/sessions/remote/{claude_remote_session_id}/messages`. Some notes for the assistant, which Claude's apps attach to a user's message and do not show to the user, are withheld. Such a `text` block arrives empty and marked `added_as_context: true`. Any other added text is delivered in full.

**A version download does not announce its size.** `GET /v1/compliance/apps/code/artifacts/{artifact_id}/versions/{version_id}` streams a single version of an Artifact as the response body. The data comes in chunks, and there is no `Content-Length`.

**The ZIP option has conditions.** On that same version endpoint, `multi_file_format=zip` yields a ZIP archive of the version's files when the version has more than one file. The exception is an Artifact whose `artifact_type` is `claude_docs` (a Claude Doc) or `claude_sheets` (a Claude Sheet).

**A 200 on delete reports a start.** `DELETE /v1/compliance/apps/code/artifacts/{artifact_id}` is a destructive, irreversible operation that permanently removes a Code Artifact and all its versions. When it returns 200, the deletion has been initiated and the Artifact has been claimed, while content removal completes asynchronously.